`T` in `client.Messages.Create<T>()` is a plain C# class or record that acts as the schema for structured outputs, Claude's schema-following JSON replies. The Claude C# SDK derives a JSON schema from `T` and transforms it. Since the type argument supplies the format, the `MessageCreateParams` object needs just `Model`, `MaxTokens` and `Messages`.

```csharp
var client = new AnthropicClient();

var response = await client.Messages.Create<ContactInfo>(new MessageCreateParams
{
    Model = Model.ClaudeOpus5_6,
    MaxTokens = 1024,
    Messages = [new UserMessageParam { Content = "John Smith wants a demo next Tuesday." }],
});

public record ContactInfo
{
    public string Name { get; set; } = "";
    public bool DemoRequested { get; set; }
}
```